`ZOOM_VIDEO_SDK_SECRET` is used for Video SDK token/signature generation in a Zoom Video SDK app. The Zoom plugin for Claude, in Anthropic's knowledge-work-plugins repository, lists it in its Video SDK environment variable reference as "Yes (server only)": the variable is required, but only on the server. Developers find the value in Zoom Marketplace, under the Video SDK app's App Credentials.